Long prompts that prescribe the scene can inadvertently push an image edit into compose mode, where a new picture replaces the avatar photo. The remedy is to trust the reference image and describe only what is new. A prompt built that way edits `@Image1`, the avatar, to add a product "matching @Image2 EXACTLY", where `@Image2` is the product photo, then closes with:

```
Keep the room, lighting, outfit,
hair, makeup, jewelry, and pose framing unchanged from @Image1.
```

This is the correct setting-locked example given by the QuickDesign skill in anthropics/claude-plugins-community.